**Q: Steps to turn on subagents in the Claude Agent SDK (Python)?**

There are three.

1. Add `"Agent"` to `allowed_tools` in `ClaudeAgentOptions`. The Agent tool (named `Task` before claude-agent-sdk 0.2, and still accepted under that name) is what lets the main agent invoke subagents.
2. Tell the main agent how to delegate tasks. Put the instruction in its system prompt, or define it more generally in its CLAUDE.md.
3. Create one markdown file per subagent in `.claude/agents/`, such as `.claude/agents/financial-analyst.md`.

Steps one and two look like this in code:

```python
from claude_agent_sdk import ClaudeAgentOptions

options = ClaudeAgentOptions(
    model="claude-opus-5-5",
    allowed_tools=["Agent"],
    system_prompt="Delegate financial questions to the financial-analyst subagent. Do not try to answer these questions yourself.",
    cwd="chief_of_staff_agent",
    setting_sources=["project", "local"],
)
```

Subagent files count as filesystem settings, and `setting_sources` controls which of those are loaded.